A karaoke app keeps one Claude secret per service in its vault, and a rotation script refreshes them. The engineer preparing a move to a Google Cloud project plans to copy those secrets across or mint a matching set.

Neither step belongs in the plan. Claude Models on Google Cloud (Anthropic managed) is the Claude API run by Anthropic and reached through a Google Cloud project, and setting it up creates a new Anthropic organization. API keys from the existing organization don't carry over. Access is recreated by granting IAM roles, Google Cloud's permission grants, on the project instead of creating API keys.

Two other things stay behind as well: workspaces and Claude Console settings. The engineer writes down how the karaoke app's workspaces and settings are arranged today, then recreates that configuration in the new organization.